**Q: We built an MCP server. Do we now have to build a separate "connector" so people can use it in Claude?**

No, the server and the connector are the same thing seen from two sides. The Model Context Protocol (MCP) is the open standard behind Claude's connectors. You, the developer, build an MCP server. When someone adds that server to Claude, they see it as a connector. "MCP server" is the builder's term, and "connector" is the name that Claude's users see. Before rolling it out, check that your server fits what Claude's client supports, including its transports, authentication, protocol features and limits.